Session progress notes are kept in `claude-progress.txt`, security settings in `.claude_settings.json`, and the environment setup script in `init.sh`. The test cases, treated as the source of truth, are in `feature_list.json`, and a copied specification appears as `app_spec.txt`. These files sit beside the generated application code in any project directory produced by running the Autonomous Coding Agent Demo, a project in Anthropic's claude-quickstarts repository.